**Is web fetch safer for the cache than web search?**

*I know toggling web search on the Claude API hurts prompt caching. I assumed web fetch was lighter, so I can add and remove it per request for free. Right?*

No, the two tools behave alike here. When one request has the web fetch tool enabled and the next has it disabled, or the reverse, the system cache and the messages cache are both invalidated. That is the same effect as switching web search on or off. If you want your cached system prompt and conversation history to keep producing hits, decide whether web fetch is enabled and leave that setting unchanged from one request to the next.